**Q: With forced `tool_choice` gone on Claude Fable 5.2, where exactly do I write "call this tool"? In the user message or somewhere else?**

It depends on how essential the call is. Claude Fable 5.2 rejects forced tool choice with a 400 error, so you set `tool_choice` to `{type: "auto"}` and ask for the tool in words. The usual home for that instruction is the `user` turn.

When your application requires the call, use a mid-conversation system message instead: a `role: "system"` message appended after the latest `user` turn. Name the tool, state that the call is required for this turn, and tell Claude to open its response with it. Earlier turns stay untouched, which preserves their prompt cache hits and thinking blocks. This option exists only on platforms that offer mid-conversation system messages.